Two members of a study team disagree about who should be allowed into their mid-stage NASH study. One wants a strict lab-value limit, the other a looser one, and neither can say what comparable studies chose.

Their medical writer can bring evidence with the ClinicalTrials.gov connector in Claude, which helps design eligibility criteria (the inclusion and exclusion rules for participants) by showing what prior studies typically used, down to specific lab-value cutoffs. He connects it from Settings > Connectors and asks:

```
What eligibility criteria do Phase 2 NASH trials typically use? Show me HbA1c cutoffs
```

The connector suits the question because `search_by_eligibility` supports keyword searches in inclusion and exclusion text, such as "HbA1c > 8%", and `get_trial_details` returns a trial's full eligibility criteria from its NCT identifier.